The patch job reported success, yet when Diego opened the vulnerable file in his inventory app, the old code was still there. He searched the project for changes and found none in his source files.

Nothing went wrong. The Claude Security plugin for Claude Code never applies patches automatically, because applying one is the developer's decision. The plugin writes them to the `patches/` folder inside the scan report's `CLAUDE-SECURITY-<timestamp>/` directory. Each patched finding gets one file named `F<n>.patch`, where `F<n>` is the finding's ID, such as `F1`. Beside it is a note, `F<n>.md`, that explains the change.

Diego has two ways to get a fix into his code. He can ask Claude to apply a patch and open a pull request, or he can apply it himself from his shell at the root of the repository. He should read the note first, since it has the exact command.